Setting `inferenceProvider`, the key that picks the inference backend, makes Claude Desktop open in third-party (3P) mode, with one exception: a user who chose to sign in to Claude.ai at the login screen does not get third-party mode. Two other managed-configuration keys take that choice away. Administrators can set `deploymentMode` to `3p`, or they can set `disableDeploymentModeChooser`, which the app labels "Disable Claude.ai sign-in". Either one is enough.